One bad request is enough to crash the Ruby chat program that Lucía built for her school's front office, leaving staff staring at a stack trace. The error handling advice in the Ruby version of the Model Context Protocol (MCP) "Build an MCP client" tutorial addresses this. A Ruby MCP client should wrap tool calls in `begin`...`rescue` blocks, provide meaningful error messages, and gracefully handle connection issues. The tutorial's chat loop uses the same construct around each query, so a failure prints a message and the prompt returns:

```ruby
begin
  response = process_query(query)
  puts "\n#{response}"
rescue => e
  puts "\nError: #{e.message}"
end
```

A `rescue` alone does not catch everything, since a failing tool may not raise. Lucía's client should also check `isError` on each tool result and forward it to Claude as `is_error`.